**Q: I switched to my new workspace on the Data retention page, and the Enterprise Frontier Safeguards card doesn't respond. What should I check before bothering anyone?**

Check your storage bucket. When the **Enterprise Frontier Safeguards** card can't be selected for a workspace in the Claude Console, the first thing to confirm is that the bucket passed **Test setup**. Enterprise Frontier Safeguards (EFS), in beta on Claude Models on Google Cloud (Anthropic managed), requires your own bucket, which you create and test before turning EFS on for a workspace.

If the bucket did pass **Test setup** and the card still can't be selected, contact your Anthropic account team.